**Why does a Claude cost-reduction search start by running the same config again and again, with nothing changed?**

Those repeats pay for themselves twice. First, the spread between runs of the unchanged baseline gives you the noise bar: a number that answers "how big must a delta be to be believed?" You need it before round 1, or you can't separate a real improvement from run-to-run variation. Second, the transcripts of those same runs supply the inputs for the round-0 diagnostic of the model×effort walk, the step where you compare combinations of Claude model and effort setting. While measuring the bar, read two things out of the transcripts: output-token share and turns per task. Save the transcripts as well as the scores, and no additional runs are needed for that diagnostic.